**`AnthropicBedrockMantle`, `MantleClient`, and related names**

`AnthropicBedrockMantle` (Python), `Anthropic\Bedrock\MantleClient` (PHP), and `Anthropic::BedrockMantleClient` (Ruby) sent their API key as a bearer token before Claude API version `2026-10-21` brought `Authorization: Bearer` to the standard Anthropic SDK clients. The same was true of `apiKey` in `@anthropic-ai/bedrock-sdk` (TypeScript), `ApiKey` in `MantleAwsClientOptions` (C#), and `APIKey` in `bedrock.MantleClientConfig` (Go). In Java it held for `apiKey` on three builders: `AwsBackend`, `BedrockBackend`, and `BedrockMantleBackend`.